**Worked example: a vulnerability scanner that scores well by crashing**

Consider an eval for a code-scanning feature built on the Claude API. Each case is a file, and for many files the correct answer is "no vulnerabilities found." The grader extracts a list of findings from the output and labels an empty list as a negative.

Now suppose that every request fails after its retries are exhausted, and the runner returns an empty result each time. The grader labels all of them negative, and each clean file is marked as a pass. This broken runner earns exactly the score of one that examined every file carefully and found nothing.

Two separate mistakes combine here.

**The grader merges two outcomes.** A model that asserts a negative has answered the question. An output that is empty, crashed, truncated or unparseable contains no answer. These need different labels. The problem is worth looking for in any detection, classification or retrieval eval in which "none" is a legitimate answer.

**The runner hides infrastructure failures.** Timeouts, API or rate-limit errors that survive retries, unparseable outputs, cutoffs at `max_tokens`, tools that threw and grader failures have to be kept apart from model failures. Silently scoring them as passes, as happened here, contaminates the headline number just as scoring them as 0 would.

The same scanner eval has two more outcomes that need their own handling. If the model refuses to analyze a file, that refusal is graded and reported under its own metric, so refusal-zeros are not summed with capability-zeros. If the response ends in a `schema_enforcement_failed` stop and the app does not recover, it is likewise recorded as a separate metric, and its partial output never passes, even when the fragment happens to list no findings.